Each Sunday evening Leila copies her week's spending into a note by hand. She has already linked her accounts to Claude through Personal Finance, and she would like a spending recap to appear automatically every week with no effort on her part.

Claude's feature for repeating work is the scheduled task, available on the Pro, Max, Ultra, Team, and Enterprise plans, but it won't cover this job. Scheduled tasks can't use the accounts a person has linked through Personal Finance, so a weekly task that depends on those accounts won't reach them. Leila can still schedule work that draws on other material, such as a weekly report compiled from a spreadsheet or from Google Drive. The support article "Use Personal Finance in Claude" has more details on linked accounts.